**Where to see the color-coding and cell notes**

Formatting, color-coding and in-cell notes about concerns do not all show up in the conversation when Claude builds a vendor comparison. What appears there is a preview limited to the basic structure of the spreadsheet. To view the full comparison, for instance before presenting it to a CFO, the user needs to download and open the actual Excel file that Claude created.